A legislative staffer is drafting a memo on whether AI can speed up security work in government, and she wants a public claim from a government that has tried it.

One appears on Anthropic's Claude for government page, in an unnamed testimonial about Alberta's government. It opens with the duty involved: "Albertans trust their government with sensitive information, and it is our responsibility to protect it." The claim follows: "By using AI to find and fix vulnerabilities across our systems, we accomplished in hours what would have taken years."

The comparison of hours to years is the speaker's own. In her memo, the staffer should attribute it to an unnamed testimonial published by Anthropic.